**Reports by project tag and upgraded projects**

A report by project tag groups or filters Claude usage and cost by a tag such as `cost_code`, through Claude Platform's Usage and Cost Analytics API (beta, header `analytics-usage-cost-2026-08-24`). An upgraded project has two IDs, the classic project's `claude_proj_` ID and a new `chan_` ID, and the report handles them in one of two ways. When the upgrade copied the classic project's tags, usage from both IDs shares a tag value until a tag changes on one of them. When it didn't, `chan_` usage from before a tag is set on that ID has no tag value.